How many opt-in flags does a chess-coaching site need before it can tell players what Claude is working on during a long analysis? The developer expects a list, but the answer is one.

The feature is thinking titles, short status lines streamed on the Messages API while Claude thinks. It is in beta, and its only required beta header is `thinking-display-titles-2026-12-01`. A beta header gives access to experimental features and new model capabilities before they become part of the standard API. It must accompany each request, and `"titles"` without it returns a 400 error. HIPAA-enabled organizations get a 400 error for sending it.

In the Python SDK, the value goes in `betas`:

```python
client = anthropic.Anthropic()

with client.beta.messages.stream(
    model="claude-opus-5-6",
    max_tokens=16000,
    betas=["thinking-display-titles-2026-12-01"],
    thinking={"type": "adaptive", "display": "titles"},
    messages=[{"role": "user", "content": "Plan a month of endgame practice for a club player."}],
) as stream:
    for event in stream:
        if event.type == "thinking":
            print(event.thinking, end="", flush=True)
```